**The status line in Cowork and Chat**

The line in Cowork and Chat that shows what Claude is doing received new wording in Claude Desktop v4.23118.0 (2026-11-05) for third-party deployments. It read "Needs your input" while a task waited for the user. Once Claude had sent nothing for two minutes while no tool was running, it read "Nothing new from Claude for 2 minutes" and counted up from there.